**Q: Does fast mode need a special client or method in the Anthropic Python SDK? I already call `client.messages.create`.**

Keep the method you have. With Claude Opus 5.5, fast mode (up to 2.5x higher output tokens per second, at premium pricing) takes one additional argument, `speed="fast"`:

```python
import anthropic

client = anthropic.Anthropic()

response = client.messages.create(
    model="claude-opus-5-5",
    max_tokens=4096,
    speed="fast",
    messages=[
        {"role": "user", "content": "Refactor this module to use dependency injection"}
    ],
)

for block in response.content:
    if block.type == "text":
        print(block.text)
```

The reply arrives as a list of blocks in `response.content`, and the loop prints those whose `type` is `"text"`. Before swapping in another model, check that it has fast mode on your platform and whether it needs the `fast-mode-2026-02-01` beta header. On Microsoft Foundry, leave `speed` out and use a deployment of a `-fast` model.